**`ReadInventoryManifests` through `DescribeBucketKey`**

Five statements in the `anthropic-verify` policy (the verify role's policy in the Enterprise Frontier Safeguards Amazon S3 Terraform file) cover calls that Anthropic did not make when the file was written:

- `ReadInventoryManifests`: `s3:GetObject` on inventory `manifest.json` and `manifest.checksum` files
- `ListInventoryReports`: `s3:ListBucket` on `inventory/*` and `safeguards-data/inventory/*`
- `ReadBucketTags`: `s3:GetBucketTagging`
- `ReadIntelligentTieringConfiguration`: `s3:GetIntelligentTieringConfiguration`
- `DescribeBucketKey`: `kms:DescribeKey` on the bucket's key

Each is granted so that a later use needs no update. The copy listing them is for review only; customers run the **Connect storage** dialog box's file.